`meetingNumber` and `passWord` are join payload fields of the Zoom Meeting SDK, and they have no place in a join flow for a custom video session. Meeting IDs and `join_url` are likewise unused there. According to the `build-zoom-video-sdk-app` skill of the partner-built Zoom plugin for Claude (in Anthropic's knowledge-work-plugins repository), the product that uses none of these four identifiers is the Zoom Video SDK.